A nursing student preparing a seminar talk wants to ask Claude questions about a treatment. Her instructor will ask where every statement came from, so she needs answers that trace back to published studies she can check herself.

Scite is aimed at that need. It is listed in the Claude marketplace at claude.com/marketplace/plugins/scite under the tagline "Evidence-based answers grounded in research." According to its listing, Scite delivers answers grounded in peer-reviewed research that users can verify. The verifiable part matters most to this student, because she can follow an answer back to the research behind it before putting it on a slide. To start, she opens Scite's marketplace page and selects the "Add to Claude" button, which opens in a new tab.